**The restating system message and its slot**

The restating system message is a `role: "system"` entry that repeats an instruction, effort level or tool change after Claude API compaction (beta, `compact-2026-09-04`). Its slot is directly after the new `user` message of the next request:

```text
1. compaction block
2. kept turns, if any
3. user message
4. role: "system" message
```

Kept turns are the turns that follow the block. On a model with preserved thinking, such as `claude-opus-5-5`, putting the entry before or between them invalidates every kept thinking block that comes after it.